# Support case notes: three things that went missing in Claude Desktop

Each case below traced back to a deliberate change in a November 2026 release of Claude Desktop.

**Case 1: a scheduled task ran without its file.** A Windows user's Cowork task was supposed to include an attachment stored on a second local drive. The file was encrypted with EFS (Encrypting File System). Since v6.28899.6 (2026-11-20), Cowork no longer attached such files from a local drive other than the app's data drive, nor from some sync folders. The task wasn't canceled: it proceeded without the file, the app said that it couldn't attach it, and Claude was told. Ordinary messages were treated the same way.

**Case 2: a first message never arrived.** A user had typed a message while the page was still loading, then changed organization in a second window. Under v6.28899.2 (2026-11-19), that switch cleared the typed text, and a first message waiting to send stayed unsent. The app showed a notice about it.

**Case 3: a log had fewer entries.** An administrator logged tool calls with a `PostToolUse` hook defined in Claude Code's managed settings. Following v6.28899.2, the hook didn't run when a tool call was refused before the tool started, and those calls dropped out of the log.

The first two cases came with a message in the app, so the user could be asked what it had displayed. In the third, the evidence was the absent entries, all of them for calls refused before the tool began.